**Hard block or pause: choosing the right control**

Anyone who needs a command blocked outright in Claude Code should use permission rules, according to the README of the Blast Radius mod. Blast Radius does a narrower job: it pauses a risky shell command and waits for Proceed or Cancel. No sandbox is involved, and once Proceed is pressed the command executes unchanged. The README's term for the mod is a safety net, which it sets apart from a permission system.